**On-call runbook: thinking blocks failing the prefix check (Claude API)**

Use this when a conversation with preserved thinking, on a model such as `claude-sonnet-5-6`, starts failing the prefix check. That check fails when something before a thinking block changed after Claude produced the block, or when a thinking block between others was left out or moved.

**1. Identify the signal.** You have either the 400 error "The block is bound to a different conversation" or an entry in the response's `input_transformations` array, which needs the beta header `thinking-binding-controls-2026-08-01`. An entry of type `thinking_dropped` with reason `prefix_binding_mismatch` means the content ahead of the block isn't what the block recorded, so the block was dropped. Your job is to find what your code changed.

**2. For a 400 error that names no change,** compare the requests yourself. Look at compaction early: sending a compaction block while the messages it summarizes are still in the history is one cause.

**3. For an entry,** take the `path` of the first one. Compare `system`, `tools`, and `messages` up to that path with the conversation as it stood when the block was produced. When every block is listed, begin with `system` and `tools`.

**4. If there are no request logs,** send the request again with the beta header and `thinking.block_binding.prefix_mismatch_behavior` set to `"error"`. The message may include a sentence that says what differs, though not always.

**5. If the comparison shows nothing,** check for:

- an image or document URL whose content changed
- an MCP server with a changed tool list
- a thinking block that was left out, moved, or put back

**6. If a proxy or library that isn't yours is in the path,** compare what it sends with what your code sent, and take any difference to its maintainer.